**Q: My app answers questions about things that happened in late summer 2026, purely from the model's memory. Which Claude models fit?**

A: Compare the reliable knowledge cutoff, which is the date through which a model's knowledge is most extensive and reliable. Claude Opus 5.6 and Claude Sonnet 5.6 both have an October 2026 cutoff, so late summer 2026 falls inside their range. Claude Fable 5.2 and Claude Haiku 5.5 have a June 2026 cutoff, which is earlier than the period you care about. For Claude Opus 5.6, the training data cutoff is also October 2026, the same month as its reliable knowledge cutoff.